**Q: I'm poking around Anthropic's anthropics/healthcare repo and found a file called 04-protocol-operations.md in the clinical trial skill. What part of the protocol does it actually write?**

That file, `references/04-protocol-operations.md`, defines Step 4 of the clinical-trial-protocol skill, titled "Clinical Protocol Operations and Statistics." Its job is to produce Sections 8-11 of a clinical study protocol, which are the operational, assessment and statistical sections. Concretely, it supplies the efficacy and safety assessments, the adverse event reporting content, a statistical analysis plan that includes a sample size calculation, regulatory and operational considerations, and the references that round out the protocol. The skill's README warns that its protocols are preliminary and are no substitute for review by a professional biostatistician.